On a whiteboard at an insurance-claims startup, someone has drawn a grid: every speed idea for their Claude API claim-triage service down the side, the same ideas across the top, and a plan to test each cell. Then a colleague multiplies the cells by the number of claims in the test set, and the room goes quiet.

That grid is a full cross of every lever (a change that may cut latency) with every other lever, and it is unaffordable on any real eval. The measured latency search replaces it with stages, run per workload. Caching is measured first, and model, effort and thinking are then swept together. Each remaining change is measured once, and sets of changes are tried on the best configurations from the sweep. If the startup also runs a second Claude API workload, that one goes through the stages separately.